**What a smoke test should assert**

For a fitness-coaching app on EKS, a developer is scripting a post-deploy check. The script trades the pod's identity token for Claude API access, and it needs a pass condition more precise than "some JSON came back."

That trade is the token exchange of Workload Identity Federation (WIF), performed at `https://api.anthropic.com/v1/oauth/token`. A successful response contains two values worth testing. One is `access_token`, which starts with `sk-ant-oat01-`. The other is `expires_in`, which is expressed in seconds.

The script can pass when the prefix matches and `expires_in` is present. These signs of success are identical for an EKS projected service-account token and for a token issued by AWS STS `GetWebIdentityToken`. If the exchange fails with a `401` `authentication_error` reading `Authentication failed`, the deny reason is on the Claude Console's authentication history page.